# Decision guide: an MCP app widget renders but misbehaves

This guide follows the troubleshooting advice of the `build-mcp-app` skill in the `mcp-server-dev` plugin from `anthropics/claude-plugins-official`. It applies to widgets built with `@modelcontextprotocol/ext-apps`, which run in a sandboxed iframe inside the chat.

**Is the widget showing old HTML after an edit?** Desktop caches UI resources. Fully quit it with ⌘Q and relaunch; closing the window does not clear the problem.

**Does the page appear while its JavaScript does nothing?** Inline event handlers are blocked. Replace every `onclick="..."` attribute in the HTML with `addEventListener`.

**Are there errors from `eval` or `new Function`?** The script-src restriction causes them. Remove both and use `JSON.parse` for data.

**Are external images broken?** An `<img src>` pointing outside the widget fails because of the Content-Security-Policy (CSP) `img-src` rule combined with referrer hotlink blocking. Have the server fetch the image and inline it as a `data:` URL in the tool result payload.

**Do links or popups do nothing?** The sandbox lacks `allow-popups`, which disables both `window.open()` and `<a target="_blank">`. Call `app.openLink({url})` in place of `window.open()`, and intercept clicks on anchors:

```js
card.querySelector("a").addEventListener("click", (e) => {
  e.preventDefault();
  app.openLink({ url: e.currentTarget.href });
});
```

**Is the cause still unclear?** Open the devtools console that belongs to the iframe itself. CSP violations are logged there, so the main app's console is the wrong place to look.